A cost estimator at an appliance maker asked molders to price a knob at two order sizes. One molder sent back a single figure described as an average, and now he cannot tell what the smaller order would really cost.

The bid-comparability reference in the Claude for Manufacturing plugin's supplier-quote-request skill says a quote request should rule this out in advance. It should require the unit price at each stated quantity separately: "Not an average, not a blended rate." The supplier gives one line for each quantity break, meaning each order size that the request asked about.

If the estimator asks for 1,000 and 5,000 pieces, every bid should show one unit price at 1,000 and another at 5,000. The rule is part of a format fixed up front so that the buyer compares actual offers instead of reconstructing them.